**How to watch cache use and spend limits in a Claude Code session**

These steps rely on features that Claude Code 2.1.251 added on August 28, 2026. Check the installed version first:

```
claude --version
```

**1. Read the prompt-cache figures.** Run `/cost`. Version 2.1.251 added a line about the prompt cache for the current session. It reported the hit ratio, the misses, the number of tokens re-cached, and whether the cache was warm or cold.

**2. Bring the cache data into a status line script.** The release added a matching `prompt_cache` object for scripts that produce the status line, which gave a script access to this data without anyone typing `/cost`.

**3. Check the spend limit, if one applies.** Run `/usage`. The release added a Spend limit bar there for developers who work behind a Claude apps gateway that has spend limits. The matching status line field was `rate_limits.spend_limit`, and it carried the same gateway condition.

**4. Look at re-cache cost when resuming.** A `SessionStart` hook that fired on a resume began receiving the session's staleness and the estimated re-cache cost in 2.1.251.

**5. Put a check around model switches.** The same release introduced the `PreModelSwitch` and `PostModelSwitch` hook events, which let hooks block a switch of model, confirm it, or annotate it.

The two commands answer different questions. In 2.1.251, `/cost` held the per-session cache line, while `/usage` held the gateway's Spend limit bar.